A new hire at a museum audio-guide company inherits a Ruby codebase whose config file mentions an ID beginning with `env_`. Before changing anything, she wants to see which runtime setups exist for the agents and look closely at that one.

In Claude Managed Agents these setups are environments: named configurations, with settings such as networking, that a session points to through `environment_id`. The Ruby SDK has two read calls for them under `client.beta.environments`. One lists the environments, and the other fetches a single environment by its ID.

```ruby
require "anthropic"

client = Anthropic::Client.new

# List environments
environments = client.beta.environments.list

# Retrieve a specific environment
env = client.beta.environments.retrieve(environment.id)
```

She can start with `list` for the overview, then pass the `env_...` value from the config file to `retrieve` in place of `environment.id`.